Claude API billing through a Claude Console account charges only for successful API calls and completed tasks. A failed request isn't charged. One case needs attention: when the client disconnects or times out in the middle of a request that was on track to succeed, the request is still charged. Losing the connection on the client side therefore does not make such a request free.